A data engineer lets Claude Code work in auto mode with sandboxing on. One command in his task has to download something from a particular host, and he does not want that host reachable by every later command. Claude Code 2.1.271 addressed this with a per-command `allowed_domains` on three tools: Bash, PowerShell and Monitor. The hosts that a command needs are reviewed together with the command itself. They are then opened for that one command alone, and any other host is refused. Access granted for the download does not pass to the next command, which has its own hosts reviewed. The feature was added for auto mode with sandboxing, so both conditions matter to him.